**Raw rate limit responses from Claude's Admin API include `next_page`. Must I write paging logic in Python, for the org list and the workspace list both?**

You don't need to. Iterating either result in the Python SDK fetches more pages automatically. The Rate Limits API has one read call per level, both on `anthropic.Anthropic()`:

```python
import anthropic

client = anthropic.Anthropic()

# Organization-level limits
for entry in client.organization.rate_limits.list():
    print(entry.group.type)

# One workspace's overrides
for entry in client.organization.workspaces.rate_limits.list(
    "wrkspc_01JwQvzr7rXLA5AGx3HKfFUJ"
):
    print(entry.group.type)
```

The first call returns limits applied at the organization level. The second takes a workspace ID and by default returns only that workspace's overrides, meaning values stored on the workspace in place of the organization's. Both need Admin API credentials, and keys scoped to a single workspace don't work.